**I don't want staff opening Claude Cowork to a blank slate on launch day. Is there a way to give them ready-made workflows?**

Plugins are the tool for this. They are how an organization curates the Claude Cowork experience, offering repeatable workflows you can govern. Seed your private plugin marketplace, if that applies to your organization, and users get high-value workflows from day one instead of starting from scratch. Two admin tasks belong before launch: configuring distribution policies and pre-approving plugins. The article "Manage Claude Cowork plugins for your organization" covers plugin management for admins.